At month end, an outsourced CFO is adding a client's wallets and one exchange account to Tres Finance. The wallet upload returns a failure, and later the exchange refuses the key she supplied. She wants to know whether both problems are handled alike.

The tres-wallets-upload skill in the TRES Finance plugin for Claude Code treats them as two cases. It creates wallets through a mutation (a write call) on the TRES MCP API. When that mutation returns an error, the skill tells Claude to show the error per wallet and offer a retry. When exchange credentials are rejected, it tells Claude to show the validation error and prompt the user to re-enter the credentials.

For the wallets, she reads each error and decides whether to retry. For the exchange account, she reads the validation error and provides the credentials again.